A sea-freight brokerage serves customers in English and Chinese, and its developer wants evidence that a Claude research agent can write port-conditions briefs in both languages. She turns to Anthropic's cost-and-intelligence guide for Claude Platform, which measures models on DeepResearch Bench II. That benchmark for deep research agents (Li et al., arXiv:2601.08536, 2026) has 132 tasks across 22 domains, graded against binary rubrics derived from experts. Anthropic ran a 50-task subset, half in English and half in Chinese, which matches her language mix.

Two cautions belong in her notes. Claude Opus 4.6 judged Anthropic's runs, while the original benchmark uses a different judge, and an Anthropic judge may favor the house style. The scores also cannot be compared with the benchmark's leaderboard, so she uses them only to compare the Claude settings with one another.